**What `client.beta.sessions.archive(session.id)` changes**

`client.beta.sessions.archive(session.id)` in the Python SDK stops new events from being sent to a Claude Managed Agents (beta) session and preserves the history it already has.

```python
client.beta.sessions.archive(session.id)
```

A `running` session cannot be archived. Send it a `user.interrupt` event by itself, wait until its status is `idle`, and then make the call. With a workflow run still open, the call might return a 400 error, or it might succeed and end that run.